**We resell Claude API access and are rolling out user profile IDs while customers have chats open. Any side effects?**

One to expect: those conversations can lose their earlier thinking blocks. Companies that buy API access from you get user profiles with `access_type` set to `passthrough`. When a conversation switches to a `passthrough` ID, or away from one to another ID or to none, the Claude API can drop the thinking blocks from earlier turns, and the reply is produced without that reasoning.

Send the ID anyway when you first roll it out, and expect this effect in conversations already in progress. After that, keep the same `passthrough` ID on every request in a conversation, including token counting requests, whose count can otherwise leave those blocks out.